A developer who can wait for Claude's answers can pay half the standard price for them. The halving applies to all token usage, and the trade-off is that processing happens asynchronously. The feature that offers this pricing is the Message Batches API, reached at `POST /v1/messages/batches`, which takes ordinary Messages API requests as its input.